**What happens to Claude Code managed settings when their group is deleted**

Deleting an RBAC Group in a Claude Enterprise organization does not drop its Claude Code managed settings from the ordering of groups. No member is matched by those settings anymore, yet they stay in `rbac_group_order`. For as long as the deleted group has settings, it also keeps appearing in the results of `GET /v1/organizations/claude_code/managed_settings/rbac_groups`, an endpoint of the beta Claude Code Managed Settings API.